Sending a new list of `tools`, `mcp_servers` or `skills` overwrites the agent's whole existing array; leaving the field out keeps it, and `null` or `[]` empties it. `metadata` behaves differently, combining key by key, with a `null` value removing an individual key. Among scalar fields, which are simply swapped for the new value, `null` can wipe `system` or `description`, but `model` and `name` remain mandatory. Anything not sent stays as it was. These rules are the update semantics for agents in Claude Managed Agents.